**How would I pick out advisor activity from normal subagent activity on a Managed Agents event stream?**

Match on the reserved name `anthropic.advisor`. In Claude Managed Agents (beta), an advisor consultation produces the same thread events that any other session thread does, so the event type won't separate them, but the name will. It turns up in two places:

- As `agent_name` on the thread lifecycle events, such as `session.thread_created`.
- As `from_agent_name` on the event that delivers the advice.

A filter that checks only `agent_name` catches the lifecycle but misses the advice delivery, so test both fields. Expect `session.thread_status_terminated` for the advisor thread when its consultation ends.